A freight-tracking startup wants its dispatch assistant to look up port closures on the live web. An engineer sees that Amazon Bedrock lacks Claude's built-in search and assumes that every AWS-named route to Claude lacks it too, so she starts writing a scraper.

She has conflated two platforms. Claude Platform on AWS is operated by Anthropic and offers same-day parity. It is separate from Amazon Bedrock and has its own feature availability. The server-side web search tool is generally available on Claude Platform on AWS and not supported on Bedrock. The server-side web fetch tool follows the same pattern, and message threads are in beta on Claude Platform on AWS while Bedrock does not support them. Running the assistant on Claude Platform on AWS lets it use the web search tool in place of the scraper.